**I'm new to this. If I want to ask Claude about price per square foot or comparables in an American market, is that what the fragua-data-usa skill is for?**

Yes, both topics appear in its description. The `fragua-data-usa` skill is part of the Fragua Data USA plugin in the Claude marketplace, and its job is to answer questions about U.S. real estate markets and demographics. It does this with the Fragua Data USA connector, which is included in the same plugin. According to the skill's description, it should be used when the user asks about subjects such as home prices, price per square foot, supply, listings or comparables. Demographic questions about the U.S. fall within its stated scope too, alongside the market questions.